A coding agent that refactors large repositories keeps stopping partway through long turns after its move to Claude Opus 5.6. The visible output looks short, so the developer doubts that the output cap is to blame.

The cap is worth checking. On Claude Opus 5.6, thinking is counted toward `max_tokens`, the Messages API limit for a response (`maxTokens` in Java and PHP, `MaxTokens` in C# and Go). Reasoning uses part of that allowance, so a low value can cut a long turn off.

The recommended starting points are 128,000 for agentic coding, or 64,000 for other work at `xhigh` or `max` effort. This agent does agentic coding, so the developer sets `max_tokens` to 128,000. With limits that high, the response should be streamed.